Invented deal multiples and silent omissions are both ruled out by S&P Global's tear-sheet skill in anthropics/financial-services. With no results from the tools, Claude is to write "Precedent transaction data not available from data source". When the M&A tools do return recent deals among the target's peers or in its sub-sector, each is listed by Date, Target, Acquirer, EV ($M), EV/Rev and EV/EBITDA (EV is enterprise value) to show the revenue multiples at which targets were valued. That list is the precedent transactions table of the Corporate Development tear sheet.